**Redacted versus stripped headers at the hook**

Redacting a header in the checks that Claude Code's self-hosted Agent Proxy sends to Anthropic doesn't hide it from the proxy's request hook, the executable named `request`. The hook's input shows the true value, as it does for the session's `Authorization`. Duplicated headers collapse to a single line with the forwarded value, and `Host` leads the list ahead of the session's own headers. What the hook never reads is `Proxy-Authorization` and the headers named in `SELF_HOSTED_AGENT_PROXY_STRIP_HEADERS`.